At a regional newspaper, the IT administrator's nightly job can list the tool sets that Claude uses in Slack. When she adds a step that creates a new one, it fails with `api_key_scope_missing`.

That error comes from the Claude Tag API, which is in beta for Claude Enterprise organizations and calls these tool sets bundles. It means the API key lacks the scope, or permission, that the request needs. `GET` requests need `read:claude_tag`. `POST` and `DELETE` requests need `write:claude_tag`. Listing bundles is a `GET` and creating one is a `POST`, so her job needs a key with both scopes.

Only the organization's primary owner can create the key, in **Organization settings > API** in claude.ai. She should limit who holds it, because a key with `write:claude_tag` can change credentials and network access that people added in claude.ai.